Looking up a user, members, numbers or token information is covered by six tools in one fax plugin for Claude. Two of them have names beginning with "list": `list-members` and `list-numbers`. The other four begin with "get": `get-user`, `get-member-details`, `get-number` and `get-token-info`. The plugin whose Claude marketplace entry lists all six is Fax.Plus.